**Everyone says to use one OAuth app for Claude sign-in. Does that include the environment where I test connector sign-up?**

No, testing gets its own app. The one-app advice covers your product and your connector. For testing, run a test server, which is a copy of your connector and its authorization server that your listing doesn't use. Then create a separate OAuth app in the Claude Console with the same client type as your main app and set it up the same way, but with the test server's redirect URI. Give the test server that app's client ID. The test app doesn't need to be published. Signing in with Claude is a Beta Service, so endpoints and parameters can change.